**Why does turn 60 of a plain Claude Messages API conversation cost more up-front work than turn 2, and how would a thread change that?**

On a plain request, every turn uploads the entire conversation again, and the API validates and tokenizes all of it again. By turn 60, that means repeating the work for the 59 turns that came before. A message thread, the beta enabled by the `message-threads-2026-08-12` header, keeps the conversation on the server for a short time, so most of that upload, validation and tokenizing covers only the new turn. Two things follow: request bodies get smaller, and time to first token stays lower and steadier while the conversation grows. Long agent loops gain the most.